**Troubleshooting a First Prompt Eval Run**

This entry covers the Python evaluation pipeline from the Claude Academy course "Claude with Amazon Bedrock", in which `run_eval(dataset)` sends each test case to Claude and returns a list stored as `results`.

**Symptom: the run seems to hang.**
A wait is normal. Even with Claude Haiku, working through a full dataset can take 30 or more seconds, so allow at least that long before suspecting a fault.

**Symptom: the results are hard to read.**
Format them as indented JSON:

```python
print(json.dumps(results, indent=2))
```

Expect an array in which every object stands for one test case execution. Each object holds Claude's output, the original test case definition and the score.

**Symptom: Claude's replies are much longer than needed.**
Look at the prompt template. The course's starting template is this:

```python
prompt = f"""
Please solve the following task:

{test_case["task"]}
"""
```

Nothing in it tells Claude what format to use, and without formatting instructions Claude is likely to return more verbose output than the eval requires. The course keeps the prompt this simple on purpose at the start and refines it while iterating on the evaluation, so long answers on an early run are expected and are addressed by revising the prompt.

**Symptom: every test case scores 10.**
The initial pipeline sets `score = 10` as a hardcoded stand-in for grading. It exists to test the structure of the pipeline, and it will stay identical for all responses until a real grader that evaluates correctness takes its place.